**Making sure the single-cell reference covers every expected cell type**

Every cell type expected in a spatial transcriptomics sample should be present in the single-cell reference used for deconvolution, the estimation of cell type proportions per spot. The types in a reference `adata_sc` can be listed with:

```python
print(adata_sc.obs['cell_type'].value_counts())
```

Missing cell types are the stated cause of proportions that come out as NaN, meaning not a number. The scvi-tools skill in Anthropic's bio-research plugin documents this in its spatial deconvolution reference, where the issue is called "NaN proportions".